Lead is the leadership role in Model Context Protocol (MCP) collaborative groups, and each group has one or more people in it. In Interest Groups, the groups that facilitate discussion and knowledge-sharing, Leads are referred to as Facilitators. Working Groups, which produce concrete deliverables, use the title Lead. This naming is set out in SEP-2149, a Specification Enhancement Proposal created on 2025-01-15. SEP-2149 has Final status and records the design as accepted, without changes that came after finalization.